**Q: Isn't an MCP elicitation response just yes or no? I only handle submit and reject.**

There are three outcomes, so your handler is missing one. When a Model Context Protocol (MCP) server requests information from a user through elicitation, the user's response maps to one of these actions:

- `accept`: the user provides the information through UI controls such as text fields, dropdowns, or checkboxes.
- `decline`: the user explicitly refuses to provide it.
- `cancel`: the user dismisses the request without making a choice.

An accepted form response looks like this in the client's retried request:

```json
"inputResponses": {
  "bookingConfirmation": {
    "action": "accept",
    "content": { "confirmBooking": true }
  }
}
```

On `decline` or `cancel`, the server should not carry out the action.